**Q: I've been testing my Claude summarization prompts in a Jupyter Notebook, and honestly it's getting messy now that I have more documents and a bunch of prompt variants. Did I start in the wrong place?**

You started in a good place. The Claude Cookbook's summarization guide calls a Jupyter Notebook a great way to begin prompt engineering. It also says that as datasets grow larger and prompts become more numerous, it is important to use tooling that will scale with you, which describes the point you have reached.

For evaluating summaries, the guide uses Promptfoo, an open source LLM evaluation toolkit. Its recorded run compares pass rates across combinations of models and summarization prompts, and it loads those results back into the notebook for charting.